**If I skip the email and name hashes when creating a Claude API user profile, are those keys just missing from the response?**

No, they are present with a value of `null`. The response from the beta Create User Profile endpoint (`POST /v1/user_profiles`) includes every field of `external_user_details`, the platform-stated details about the customer, whether or not the request supplied them. A request that left out both hashes gets back:

```json
"external_user_details": {
  "account_status": "active",
  "country": "US",
  "email_hash": null,
  "entity_type": "business",
  "name_hash": null,
  "onboarded_at": "2024-11-02T08:15:00Z",
  "reference_id": "user_12345"
}
```

Check for `null` rather than for a missing key. The whole object is absent under the legacy `user-profiles-2026-03-24` and `user-profiles-2026-08-18` beta headers.